What does a self-hosted Claude Managed Agents server do when nothing overrides its defaults? It accepts connections on `127.0.0.1:8400`, holds its data in memory until a restart wipes it, and produces a text log that begins at the `info` level. The listen address comes from `server.addr`. Storage is chosen by `store.backend`, whose default is `memory` and whose alternative is `postgres`. The log's shape and threshold come from `logging.format` (default `text`) and `logging.level` (default `info`).